`claude_chat_created` (object name `ClaudeChatCreated`) is the activity that Anthropic's Compliance API feed, `GET /v1/compliance/activities`, returns when a user created a chat. Its `claude_chat_id` field is the tagged ID of the created conversation, for example "claude_chat_01HX...". The optional `claude_project_id` field is the tagged ID of the project the chat was created in, if any, for example "claude_proj_01HX...".